**What goes in the claude-for-legal shared company profile, and what does each plugin still ask separately?**

According to the cold-start-interview skill of the ai-governance-legal plugin in Anthropic's claude-for-legal repository, the shared profile holds nine items: practice setting, company name, industry, what the company sells, size, jurisdictions, regulators, risk appetite and escalation names. Once that profile exists at `~/.claude/plugins/config/claude-for-legal/company-profile.md`, those questions should not be asked again. Plugin-specific questions stay with each plugin. The skill's examples of these are playbook positions, review framework, house style and supervision model.